On `BetaLimitedNetworkParams::new()`, the `.allowed_hosts([...])` method names the hosts that an agent may reach from a limited-network environment in Claude Managed Agents (beta). The brackets hold the hosts that the agent needs for its job. In the Anthropic Rust SDK, the resulting value becomes the argument of `.networking(...)` on the environment's cloud configuration.

```rust
let network = BetaLimitedNetworkParams::new(); // list the hosts the agent needs in .allowed_hosts([...])
let params = EnvironmentCreateParams::new("my-dev-env")
    .config(BetaCloudConfigParams::new().networking(network));
```